**Default run mode for Claude Code subagents**

Background is the default mode for subagents in Claude Code. With nothing configured, any subagent that Claude spawns from your main conversation starts in the background, meaning it runs concurrently while you keep working. The `web-fetch` subagent is excluded from this default. A skill with `context: fork` is a separate case: Claude Code applies its rules for running skills in a subagent, whether or not fork mode is on.